**Once I've defined a custom object in HubSpot, I believe its records use the same `/crm/v3/objects/` endpoints as contacts and deals. Is that so?**

Yes. The definition, called a schema, is listed, read, created, updated and deleted under `/crm-object-schemas/v3/schemas`. According to the HubSpot plugin's API reference in anthropics/claude-tag-plugins, a schema includes `objectTypeId` (in the form `2-<n>`), `fullyQualifiedName` (in the form `p_<name>`), `properties`, `associations`, `primaryDisplayProperty` and `requiredProperties`.

After the schema is defined, you create, read, update and delete its records through either of these path forms:

```
/crm/v3/objects/{objectTypeId}
/crm/v3/objects/p_{name}
```